A database engineer named Tomasz is designing a table that records which skills his company keeps on the Claude API. He has seen one identifier, `skill_01JAbcdefghijklmnopqrstuvw`, and is tempted to make the column exactly that wide and to reject anything that doesn't match the same pattern.

That identifier is the value that goes into `skill_id`, the path parameter of the Claude API's List Skill Versions endpoint, `GET /v1/skills/{skill_id}/versions`. The parameter is a string that uniquely identifies the skill whose versions should be listed. Both the format and the length of these IDs may change over time, so a fixed-width column or a strict pattern check could later refuse a valid ID. Tomasz instead stores the ID as variable-length text, skips the pattern check, and inserts the stored string unchanged into the request path.